When background work triggers extra turns in a `claude -p` run, Claude Code's non-interactive mode, a user may see several results printed, one per turn. Versions of Claude Code earlier than v2.1.295 showed just the final turn's result in the same situation. The per-turn printing belongs to the output format that `claude -p` uses by default, which is `text`.